Per-session containers are how a cloud environment works in Claude Managed Agents (beta). Anthropic-managed infrastructure provides each session with a fresh, isolated Linux container of its own, preloaded with common languages, databases, and utilities. Two settings are left to the developer: which network rules apply, and which extra packages get installed on top of what is already there.